`@anthropic-ai/sdk` and `anthropic` both need to be at version 0.124 or later for the Claude Managed Agents self-hosted sandboxes examples in claude-quickstarts. The claude-cookbooks version of those examples had a lower floor of 0.97. Version 0.124 is where per-session secrets arrived, the credentials that each sandbox on Daytona, Modal and Vercel now gets in place of holding the environment key.